Running the Azure SQL Database engine locally, inside a container, is what the product called Azure SQL Developer offers. For agents that need to work with that local engine, Microsoft made a set of agent skills and packaged them as a plugin. That plugin appears in the Claude plugin marketplace under the same name as the product, Azure SQL Developer.